**Who said yes to that action?**

At a marketing agency, IT administrator Dele hears that people often decline the actions Claude proposes in Cowork, and he wants numbers instead of anecdotes. Cowork's OpenTelemetry monitoring supplies them on Team and Enterprise plans, once an admin has configured a collector endpoint. Sessions on a user's computer need Claude desktop app 1.1.4173 or later.

Each time a tool permission decision is made, Cowork logs a `tool_decision` event. Two attributes answer Dele's question. `decision` holds the outcome, either `"accept"` or `"reject"`. `source` says where the decision came from and is one of `"config"`, `"hook"`, `"user_permanent"`, `"user_temporary"`, `"user_abort"`, or `"user_reject"`.

Dele groups the events by both attributes. The result separates rejections whose `source` is `"user_reject"` from those whose `source` is `"config"` or `"hook"`.